# Lesson: reading a session-start script line by line

The short Python script below gives an agent in Claude Managed Agents (beta, header `managed-agents-2026-04-01`) a spreadsheet to process. It assumes that `client`, `agent` and `environment` already exist.

```python
file = client.files.upload(file=Path("data.csv"))

session = client.beta.sessions.create(
    agent=agent.id,
    environment_id=environment.id,
    resources=[
        {"type": "file", "file_id": file.id, "mount_path": "/data.csv"},
    ],
)
```

**The upload.** `client.files.upload()` sends `data.csv` to the Files API and returns an object whose `id` identifies it. No agent can read the data yet, because uploading is only the first of two required steps.

**The resource entry.** The second step is mounting, which places the file in the session's sandbox, where the agent reads and processes it. The entry in `resources` declares `"type": "file"` and passes the uploaded file's ID as `file_id`.

**The path.** `mount_path` is interpreted under the session's uploads directory, so `/data.csv` becomes `/mnt/session/uploads/data.csv` from the agent's point of view. Results travel through a different directory: whatever the agent writes to `/mnt/session/outputs/` shows up in the Files API list scoped to that session.

**What can be dropped.** The `mount_path` key is optional. Keep the uploaded file's name descriptive so that the agent can tell what the file is. Java and PHP spell the field `mountPath`, and C# and Go spell it `MountPath`.

One platform does not follow this script. On Amazon Bedrock, sessions get their files without the Files API.